An airline's operations group runs its automation on a minimal build agent that has a plain HTTP client and nothing else installed. An engineer there needs to list and manage the plugins in the company's Claude Enterprise organization from that machine.

The Plugins API works over raw HTTP, provided the engineer sets the headers himself. Without the SDK or the `ant` CLI, every request carries `x-api-key`, holding an Enterprise Admin API key, and `anthropic-version: 2026-10-21`:

```bash
curl https://api.anthropic.com/v1/organizations/plugins \
  -H "x-api-key: $ANTHROPIC_API_KEY" \
  -H "anthropic-version: 2026-10-21"
```

A request that has a JSON body also carries `content-type: application/json`. The listing call above has no body, so two headers are enough. If the agent later gets the SDK or the CLI, those tools send `anthropic-version` on their own.